Four pieces of analytical work come between collecting a company's quarterly data and charting it: comparing each key metric with estimates to see whether it beat or missed, splitting results by segment, geography and product, examining margins and guidance, and refreshing the financial model and estimates. A budget of 2-3 hours covers all four. They make up Phase 2 (Analysis) of earnings-analysis, a skill that ships in the earnings-reviewer agent plugin of the anthropics/financial-services repository.